A courier startup cleans up messy delivery addresses with an inexpensive Claude model. To improve it, the developer hands failed cases back to that same model and asks what went wrong, believing that a fair test requires one model throughout. The suggestions have been thin.

An eval hillclimb, the `/claude-api hillclimb` loop of running a fixed test set, reading failures and changing the app, involves two separate roles. The model under test does the app's work and gets scored. The model that reads transcripts and proposes changes does the diagnosis. These can be different models, and assigning diagnosis to a stronger one is often worth it.

The startup keeps its address model as the one under test, so scores still describe the shipped product. A stronger Claude model reads the eval transcripts and proposes the next edit.